**Where should FAQ and known issue articles link to, per /kb-article?**

The /kb-article skill in Anthropic's customer-support plugin (knowledge-work-plugins repository) gives each of the two article types a target. An FAQ article, which is a quick answer to a common question, should link to a detailed article. The suggested wording is "For a full walkthrough, see [Guide to X]", where the bracketed text is the link.

A known issue article, which documents a known bug or limitation, should link to its workaround. For those links, the skill's advice is to "Keep the chain from problem to solution short."